**Q: Policy done. What about actually rolling Claude out to nonprofit staff?**

Rollout is part of Anthropic's on-demand webinar "Claude for Nonprofits: An Admin's Guide to Data Handling and AI Policy." The session goes through the few steps needed to roll it out, and it supplies a short note that the admin can send to staff when inviting them. As with the rest of the session, each step is marked as applying to Team, Enterprise or both. Helping the admin invite staff with confidence is one of the webinar's stated aims.